Partial responses are a case that Claude API streaming code has to handle. A stream delivers a message as a series of incremental events, and when that stream is interrupted, the application may hold incomplete content. Code that consumes a stream, for example one opened with `client.messages.stream()` in the Anthropic TypeScript SDK, should be written with that outcome in mind and should not assume that the text received so far is the whole answer.